**`409` without an `error_code` and `409 skill_name_taken` when changing a served version**

On `POST /v1/organizations/plugins/{plugin_id}`, which sets the version members are served in the Claude Enterprise Plugins API, a `409` with no `error_code` means that an upload to the plugin or another served-version change is still in progress. Retry shortly. `409 skill_name_taken` means that the plugin is in the library marketplace and the version has a skill whose name an organization skill now uses. The fixes are to choose another version, upload one with the skill renamed, or remove the organization skill in claude.ai.